Four `CfnOutput` values expose what gets deployed: `ApiUrl` for the API Gateway endpoint URL, `FrontendBucketName` for the frontend's S3 bucket, and `DistributionId` and `DistributionDomain` for CloudFront. They belong to a TypeScript AWS CDK (Cloud Development Kit) stack that the agent must write itself. It needs least-privilege IAM roles, CloudFront with single-page-app routing, the static assets bucket, an HTTP API with CORS for the frontend origin, an esbuild-bundled Node.js 20 Lambda function, and one DynamoDB table with global secondary indexes. The requirement is in the Canopy build plan of Anthropic's archived re:Invent 2025 coding agent demo.